**Refactoring note: moving repeated settings onto the client (Anthropic Java SDK)**

A ticket-summarizing service calls the Claude API from a dozen places. Each call site asks for response validation, the upfront check that a response is well-typed, by passing a `com.anthropic.core.RequestOptions` object as the second argument to `create`, after the `MessageCreateParams` named `params`:

```java
Message message = client
    .messages()
    .create(params, RequestOptions.builder()
        .responseValidation(true)
        .build());
```

That form configures a single request. It suits a program in which a few calls need the check, but this service wants it everywhere, and a new call site that omits the argument would go without it. The Anthropic Java SDK accepts the same setting on the client builder, where it becomes the default for all method calls.

The service also depended on a launch script that passed `-Dhttps.proxyHost`. This worked because the client uses the JVM's proxy settings by default. The team wanted the proxy address visible next to the rest of the client setup, so the refactor passes `proxy()` a `java.net.Proxy` with the hostname and port.

After the change, both settings sit in one place:

```java
import com.anthropic.client.AnthropicClient;
import com.anthropic.client.okhttp.AnthropicOkHttpClient;
import java.net.InetSocketAddress;
import java.net.Proxy;

AnthropicClient client = AnthropicOkHttpClient.builder()
    .fromEnv()
    .proxy(new Proxy(Proxy.Type.HTTP, new InetSocketAddress("proxy.example.com", 8080)))
    .responseValidation(true)
    .build();
```

Call sites shrink to `client.messages().create(params)`, and each of them still gets a validated response.